**Dependencies duplicated in every checkout**

Samuel builds a Node.js service and often has several Claude Code sessions in separate git worktrees. His `node_modules` folder is enormous, and he has been linking it into each new checkout by hand so that it isn't stored several times.

Claude Code's `worktree.symlinkDirectories` setting exists to avoid duplicating large directories across worktrees. He places it next to `sparsePaths`, the list of directories to check out, under the same `worktree` key:

```json .claude/settings.json
{
  "worktree": {
    "sparsePaths": [
      ".claude",
      "packages/api",
      "packages/shared"
    ],
    "symlinkDirectories": [
      "node_modules"
    ]
  }
}
```

Each worktree's `node_modules/` becomes a symlink back to the main repository's copy. Both settings are read from the directory where Samuel starts Claude Code, before the worktree is created.